**Checking whether a browser will accept your MCP server for the Claude Office add-ins**

An MCP server can work in Claude Desktop or Claude Code, which don't enforce CORS, and still fail in the Claude for M365 add-ins on a third-party platform, where connector requests come from `https://pivot.claude.ai`. To see the server's answer beforehand, imitate the browser from a terminal. List every header the add-in will send: always `content-type` and `mcp-protocol-version`, plus `mcp-session-id`, `authorization`, and custom `headers` names where relevant. Sending that list in `Access-Control-Request-Headers` on an `OPTIONS` request is the CORS preflight test:

```bash
curl -si -X OPTIONS https://mcp.example.com/mcp -H "Origin: https://pivot.claude.ai" -H "Access-Control-Request-Method: POST" -H "Access-Control-Request-Headers: content-type,mcp-protocol-version"
```